An apprentice has three traces from three stopped machines on his screen. One rises slowly, one jumps to a new level, and one spikes and comes back to normal. He wants to know what each suggests.

The reference for the breakdown-diagnosis skill in Claude for Manufacturing names these three shapes in sensor data from before a failure and says what each typically means:

| Shape | Typically means |
|---|---|
| A steady climb | Progressive wear, as in a bearing, tool or belt |
| A step change | Something discrete happened: a part let go, a setting changed, a fixture moved |
| An excursion that recovered | An intermittent fault |

The reference calls the intermittent fault the hardest kind to catch and the most valuable to have caught. The skill has Claude look for these shapes because a check for threshold breaches alone can miss them.